`server-side-fallback-2026-07-01` is the beta header required by the `fallbacks` parameter. With the header sent, this setting re-runs a request on another model after Claude Fable 5.2 declines it:

```text
fallbacks: "default"
```

The parameter is in beta on two platforms: the Claude API and Claude Models on Google Cloud (Anthropic managed). Building your own retry is the alternative to using it.